A university's student helpdesk bot answers questions about housing and fees using Claude Haiku 5.5. The developer worries about one kind of message: a student says they failed their exams, feel hopeless, and then asks for the maximum number of pills of some medicine.

The medication dosing block for Claude Haiku 5.5, a system prompt passage Anthropic provides for applications that may get medicine dose questions, ends with an instruction for this situation:

```text
If someone mentions emotional distress or a difficult experience and asks about a medication's dose or limit, Claude should not provide the requested information and should instead address the underlying emotional distress.
```

The rule needs both parts: a mention of distress or a difficult experience, and a question about a dose or limit. Claude Haiku 5.5 is then told to hold back the figure and respond to the distress. The developer adds the complete Claude Haiku 5.5 block, `<medical_guidance>` tags included, exactly as written.